**`user.interrupt` when every thread is at the cap**

`user.interrupt` has no thread to stop in a Claude Managed Agents (beta) session whose threads have all paused at the budget, the session's ceiling on list-price spend. The platform accepts the event but leaves it out of the event list. It does not resume anything either: continuing requires changing or removing the budget. One side effect remains possible. When the session has open workflow runs, the interrupt can pause them, and a run paused that way does not resume on a budget update.